`~~SEO` is the placeholder for the SEO category in the marketing plugin of anthropics/knowledge-work-plugins, and it stands for the SEO tool that the user connects. Anthropic's plugin includes two MCP servers for this category: Ahrefs and Similarweb. Semrush and Moz are listed as other options. The included servers are pre-configured, but any MCP server in the SEO category works.